**Which endpoint gives me a timeline of logins, chats, uploads and admin changes across my Claude organization?**

Use the Activity Feed, which is part of the Compliance API. You query it with `GET https://api.anthropic.com/v1/compliance/activities`. The feed records six kinds of activity across your organization: authentication, chat, file, project, administrative, and platform activity. Results come back in reverse chronological order, so the first entry in a response is the most recent one and each later entry is older. The Compliance API has to be enabled for your organization, and the key that you send needs the `read:compliance_activities` scope.